At least 24 hours before the next billing date is the cutoff for anyone who wants to stop paying for Claude without being charged for another period. Acting earlier in the cycle does not shorten access, since the subscriber can keep using the paid plan until the current billing period ends and the cancellation takes effect. These timing rules cover Claude Pro, Max, and Ultra subscriptions.